Programmatic tool calling lets Claude invoke your tools from code running in a code execution container. Its status is stable on four platforms:

- Claude API
- Claude Platform on AWS
- Claude Models on Google Cloud (Anthropic managed)
- Microsoft Foundry (hosted on Anthropic)

Using it requires a supported model and the code execution tool at version `code_execution_20260120` or later.